**When developers must bring their own cloud credentials to Claude Code**

A developer whose Claude Code is administered from the Enterprise Admin Console avoids supplying personal cloud credentials in two situations. One is an identity provider sign-in to an Amazon Bedrock proxy. The other is an in-app sign-in that Claude Code performs with Google, Workforce Identity, or Entra ID. Everyone else must have credentials of their own, because the console can't set cloud credentials in `env`. Pointing to an AWS profile, credentials file, or helper script on the **Connection** page doesn't deliver it, so that item has to exist on the machine beforehand.